Resolution rate and merge rate were the two measurements behind one documentation company's choice of AI provider. The first applied to an assistant that answers documentation questions, and the second to an agent that proposes documentation fixes as pull requests. Multiple providers were evaluated, and Anthropic's case study says Claude consistently did better than the alternatives on both counts. The company running that evaluation was Mintlify.